An `anthropic_beta_agent` resource in the Terraform provider accepts the built-in toolset of Claude Managed Agents (beta) through its `tools` argument. In the value below, `default_config = { enabled = false }` starts every tool off, and three `configs` entries, each keyed by a tool name, turn on `bash`, `read` and `write` only.

```hcl
tools = [
  {
    agent_toolset_20260401 = {
      default_config = { enabled = false }
      configs = [
        { bash = { enabled = true } },
        { read = { enabled = true } },
        { write = { enabled = true } },
      ]
    }
  },
]
```